Selecting holdouts is the first step of the replay protocol in Anthropic's On-Call Kit, described in `eval/replay.md`. Holdouts are 5–10 resolved incidents that the team's playbooks were not mined from. Each one should be recent enough that the systems involved still exist and old enough to be fully resolved. The protocol requires every holdout to be listed, with links, in the results file.